# Design note: what an MCP client opts in to under revision 2026-07-28

This note covers a client being moved from Model Context Protocol (MCP) specification revision 2025-11-25 to its successor, revision 2026-07-28. Two features in the newer revision depend on something the client declares.

## Change notifications

Revision 2026-07-28 retired the HTTP GET endpoint as well as `resources/subscribe` and `resources/unsubscribe`. Their replacement, `subscriptions/listen`, is a single POST-response stream that stays open and carries change notifications from server to client (SEP-2575).

The client selects the notification types it wants from these four:

- `toolsListChanged`
- `promptsListChanged`
- `resourcesListChanged`
- `resourceSubscriptions`

After acknowledging, the server tags the notifications it sends with `io.modelcontextprotocol/subscriptionId`.

The client still reads notifications in a second place. Those that relate to one particular request, for example `notifications/progress` and `notifications/message`, continue on that request's own response stream and do not appear on the `subscriptions/listen` stream. The design therefore needs a handler on the subscription stream for change notifications and a handler on each response stream for request-scoped ones.

## Tasks

Tasks were an experimental part of the core protocol until revision 2026-07-28 moved them into an official extension, identified as `io.modelcontextprotocol/tasks` (SEP-2663). A client that supports the extension declares it in the capabilities of the request. The choice of when to return a task handle to such a client belongs to the server, so the client code that declares the extension has to be ready to receive one.